**A teammate told me Claude's fast mode rates stop applying once a request passes 200k input tokens. True?**

That's mistaken. Fast mode, which you request from the Claude Messages API with `speed: "fast"`, is priced as a multiplier on standard rates, and that pricing spans the full context window. Requests over 200k input tokens are explicitly included.

For Claude Opus 5.5, the listed fast mode price is $8 USD per million input tokens and $40 USD per million output tokens, and it covers a short chat turn as well as a prompt holding a 300k-token codebase. What can change the final rate are the prompt caching multipliers and the data residency multiplier, which apply on top. On Claude Models on Google Cloud (Google managed), Google Cloud sets fast mode prices.